While testing a warehouse agent, Kwame sees the server refuse one call to his company's pallet-moving tool. He wonders whether his program must send back an error so the agent isn't left waiting, or whether sending a result anyway would override the refusal.

Neither applies. For a Claude Managed Agents custom tool, configured under `tools.custom` in the Anthropic Terraform provider's `anthropic_beta_agent` resource, the server reports its decision in `evaluated_permission` on the call's `agent.custom_tool_use` event. When the decision is deny, the client does not run the tool. The server closes the call with an error result itself, any result the client sends for that id has no effect, and the agent continues.

Kwame's handler for deny skips execution and has no result to send. A `user.custom_tool_result` from the client matters in the allow case and in an ask case that the client allowed.